# A `run /login` message after the hosting app signed out or changed accounts

A Remote Control message that said to `run /login`, shown after the Claude desktop app or IDE hosting the session had signed out or switched Claude accounts, is older Claude Code behavior. Claude Code then reused its messages for a failed Remote Control login refresh in both situations, rather than the `Remote Control stopped — the app running this session ...` lines that name the app as the cause. That reuse applied to versions before v2.1.238.